# Design note: search wide, let Claude narrow, then answer

The Level 3 pipeline in the Claude Cookbook guide "Retrieval augmented generation" (published July 2, 2024) answers a question with two Claude calls through the `anthropic` Python library. One call re-ranks documents and the other writes the reply.

**Entry point.** `answer_query_advanced(query: str, db: SummaryIndexedVectorDB)` delegates all retrieval in a single line, builds one prompt from the query and the re-ranked context, and returns the text of Claude's response.

```python
documents, context = retrieve_advanced(query, db)
# prompt = query + context + instructions
response = client.messages.create(
    model="claude-haiku-5-5",
    max_tokens=2500,
    messages=[{"role": "user", "content": prompt}],
)
return get_text(response)
```

The `messages` list holds just one user turn, which carries the question, the documents and the instructions together.

**Why over-fetch.** `retrieve_advanced` asks the vector database for `initial_k` results (default 20) and has Claude keep `k` of them (default 3). The wider pool gives the re-ranker documents that a plain top-3 cut would discard. The guide's recorded run, which used Claude 3 Haiku for generation and Claude 3.5 Sonnet as judge, showed this happening often. From 20 candidates the re-ranker chose `[9, 5, 0]` for one question and `[1, 19, 10]` for another, drawing on positions far down the vector-search order.

**A limit on the pool.** Requesting 20 does not guarantee 20. In the same run the search frequently returned smaller sets, including 18, 9, 4 and 2 documents. On those questions the re-ranker had less to choose from, and with 2 candidates it could not supply 3 distinct documents.